Gareth maintains services on a build server and reaches it through an SSH session in the Claude desktop app. On his laptop, Claude's edits get security warnings. On the server, nothing seems to fire, even though he installed everything locally.

The Claude Code security-guidance plugin should be installed on the remote machine for desktop SSH sessions. Its reviews are hooks, and Desktop doesn't always send a plugin's hooks to the remote machine, so a copy on his own computer isn't always enough.

Gareth installs the plugin on the build server and then starts a new session. The prerequisites apply there too: Python 3.7 or later on the `PATH` (3.10 or later for the agentic commit review), plus a git repository for the end-of-turn and commit reviews. To confirm that reviews run, he checks the plugin's log, which is also on the remote machine.